**Naming the legal lead and escalation chain in Claude for Legal**

Who heads the legal function, and to whom matters escalate, are both recorded in the shared file that Anthropic's Claude for Legal plugins read. One entry gives the name of the GC or Head of Legal. Another gives an escalation chain written as a sequence of names joined by arrows. A user who does not enter one chain for all plugins can write "set per plugin" in that field. The Company Profile template places both entries under its "Key people" heading.